**Who writes the tests and who runs the servers in webapp-testing**

Testing a local web application involves two parts: driving the browser and managing the server or servers behind the app. Anthropic's webapp-testing skill (in the anthropics/skills GitHub repository) assigns the first part to native Python Playwright scripts that Claude writes. For the second part, handling server lifecycle with support for more than one server, the skill ships a ready-made helper at `scripts/with_server.py`.